For accountability, the venture fund Airtree keeps a record of how its AI tool is used, and it did not begin using the tool until its IT Security, Risk and Compliance managers had carried out an initial assessment. Airtree handles sensitive information across the investment lifecycle. According to Partner Jackie Vullinghs, these two controls are part of how the firm fits Claude Cowork within those requirements.